**Summary section of the Deck Check Report**

The Summary is the first section of the Deck Check Report template used by the ib-check-deck skill, part of the Pitch Agent plugin in Anthropic's anthropics/financial-services repository. It states the total number of issues found in a presentation and then gives a count for each severity level, with a short label for what that level covers. In the template, `X` stands for a count:

```markdown
## Summary
- Total issues: X
- Critical: X (number mismatches, factual errors)
- Important: X (narrative-data alignment, language)
- Minor: X (formatting)
```